More customers successfully filed their taxes in 2024, and helpfulness ratings rose, after millions of TurboTax users began receiving clear and accurate tax explanations generated by Claude. Those results come from Anthropic's case study of the company behind TurboTax. That company is Intuit, the global financial technology platform serving consumers and small businesses, which built Claude into its AI financial assistant.